All customers of a sales-email assistant share one Claude API organization. The founder has two worries: that one customer's misuse can't be told apart from everyone else's traffic, and that a security-firm customer wants a link to Anthropic's Verification Portal, where organizations apply to Anthropic programs.

Both start with a user profile on Claude Platform. The assistant creates a profile for an end customer and sends that profile's ID on every request it makes for them. Anthropic can then distinguish that customer's traffic from the founder's own and from other customers' traffic, so a restriction or a ban can apply to one user profile.

Order matters for the link. An enrollment link is created for a specific user profile, and the profile must exist beforehand. For the security firm, the assistant creates the profile first and requests the link second.